Arjun sends some Claude requests to Google's global endpoint and others to `asia-southeast1`. He has assigned a key under `us` and guesses that it applies to global traffic whenever Google happens to serve a request from the United States.

The Claude API's beta Google-managed data controls, which hold a user profile's key and bucket settings for Claude on Google Cloud's Agent Platform, work differently. Requests to the global endpoint belong to the region `global`, regardless of where Google serves them. Requests to the `asia-southeast1` regional endpoint belong to the region `sg`.

Arjun therefore sets entries under `global` and `sg` in `external_key_ids` or `buckets` with `POST /v1/user_profiles/{user_profile_id}/providers/google/data_controls`. His code should not treat `us`, `eu`, `sg` and `global` as a closed list, since Anthropic may add more regions.